**What's `auto_raise` in the effective spend limits rows, and when is it filled in versus null?**

It describes an automatic raise on the limit that the row's `spend_limit_id` identifies. In the Claude API's List Effective Spend Limits endpoint, which serves Claude Enterprise organizations only, `auto_raise` is `null` unless two conditions both hold: the row's `source` is the member's own per-user limit (type `user`), and that limit has an automatic raise. A limit inherited from any other scope type always shows `null` here.

When populated, the object has three fields. `expires_at` says when the raise expires, and `reverts_to` says what the revert will do. `spend_limit_increase_request_id` is the tagged ID (`slir_...`) of the spend-limit increase request whose automatic approval set the limit.